**Can you show me a vague prompt to Claude and how you'd fix it?**

Here is a vague opening:

```
I need to know about those things people put on their roofs that use sun - those solar panel things, I think they're called
```

A clear version of the same request reads:

```
Write three paragraphs about how solar panels work.
```

The first version circles around the topic and never says what Claude should produce. The rewrite uses simple language, names the subject (how solar panels work), sets the length (three paragraphs), and leads with the task itself. Those qualities are what make a prompt to Claude "clear."